To get a final answer after a Claude API response that held several tool calls, a Python SDK application adds two messages to the history. One is the assistant turn, `response.content`. The other is a user turn with the list `tool_results`, which has one `{"type": "tool_result", "tool_use_id": tool_use.id, "content": result}` entry per call, where `result` is that tool's output.

```python
messages.extend([
    {"role": "assistant", "content": response.content},
    {"role": "user", "content": tool_results},
])
final_response = client.messages.create(
    model="claude-opus-5-6", max_tokens=1024, messages=messages, tools=tools
)
```

The second request passes the same `tools` as the first. This sequence is the manual pattern for parallel tool use.